**Is my Claude Code new enough for Code Mode?**

An older Claude Code starts without Code Mode, the experimental, off-by-default feature where Claude makes tool calls from JavaScript that it writes. The minimum is v2.1.323, rising to v2.1.326 with agent teams on, v2.1.329 with OpenTelemetry events and metrics on, and v2.1.331 on a cloud provider. To see where you stand, use `claude --version`. If the number is lower than your setup needs, `claude update` is the fix. Users of the `stable` channel whose update stops short have two choices: move to the `latest` channel, or wait until `stable` ships that version.